JSONL, the JSON Lines format that holds one JSON value per line, gained support in the Anthropic Ruby SDK (anthropic-sdk-ruby) with version 0.1.0-alpha.1, released 2025-04-08. That alpha listed general JSONL support and JSONL uploads as separate features. It also added streaming uploads, and it allowed every valid JSON type to be encoded.